`organizationPluginsUrl` is a Claude Desktop configuration key that v1.25927.0 (2026-08-04) deprecated, among that release's changes for third-party (3P) deployments. The release removed it from the configuration reference, but the app still honored the key. Administrators were directed to a different setting, because organization plugins are better configured with `allowedPluginMarketplaces`.